A restaurant shift-scheduling app switches from Claude Opus 5.6 to Claude Fable 5.2 by changing only the model ID to `claude-fable-5-2`. The developer assumes every other setting carried over, then looks for a way to skip reasoning on trivial shift swaps.

One setting did change. The effort parameter, which steers how much the model thinks, defaults to `high` for Claude Fable 5.2 on the Claude API. Claude Opus 5.6, Claude Sonnet 5.6, and Claude Haiku 5.5 default to `medium`, so requests that never set effort moved up from `medium` to `high`. Skipping reasoning is not possible, because Claude Fable 5.2 uses adaptive thinking, where the model decides how much to think, and it is always on. The available control is effort: the developer sets it explicitly for each workload, and thinking effort is one of the factors in actual latency.